The Artifacts section of Anthropic's Compliance API sits under the path `/v1/compliance/apps/code/artifacts` and contains four endpoints. They are List Code Artifacts, Download Code Artifact Version Content, Download Code Artifact Content and Delete Code Artifact. The first three use the GET method, and the fourth uses DELETE. An Artifact here means a page or site from a Claude product, or a document made from one of Anthropic's built-in Artifact types.